Adaptive thinking on the Claude API takes no token budget; effort is what you set. A `thinking` object like this one is therefore rejected:

```json
{"type": "adaptive", "budget_tokens": 8000}
```

The response is a 400 `invalid_request_error`:

```text
thinking.adaptive.budget_tokens: Extra inputs are not permitted
```

Delete `budget_tokens` from the object, then choose an effort level for the request.